An IT administrator, Helen, gets a ticket claiming that a Python agent's Windows install is corrupt because it says `Refusing to execute batch script`. The developer asks whether she can quote the arguments differently to get past it.

Nothing is broken. The Python Claude Agent SDK raises this `CLIConnectionError` on purpose, as security hardening present from `claude-agent-sdk` 0.2.124. Windows launches `.bat` and `.cmd` files by rewriting the spawn into a `cmd.exe /c` invocation. At execution time `cmd.exe` parses the entire command line again, so a value passed as an argument can end up running injected commands. No reliable escaping for `cmd.exe` exists, which rules out the quoting idea.

Helen's answer is to supply a native `claude.exe` for the Claude Code CLI, for instance through the PowerShell installer `irm https://claude.ai/install.ps1 | iex`, and to change or remove any `cli_path` that names a batch file.